Working from a hotel before a client meeting, Noor opens Claude Code, runs `/login`, and gets `Could not resolve gateway host <host>`. A colleague beside her sees a different line: `Could not resolve the configured HTTP proxy`.

Both are trying to reach their company's Claude apps gateway, and both errors typically mean the machine isn't on the corporate network. In Noor's case, her laptop can't resolve the gateway's internal DNS name. In her colleague's case, the hostname in `HTTPS_PROXY` or `HTTP_PROXY` doesn't resolve from his machine.

Noor connects to the company VPN and retries `/login`; joining the office network would also work. Her colleague does the same. The proxy error has one more remedy: if the proxy URL in his variable is wrong, he fixes that URL.